**Briefing: the security design of the iMessage plugin for Claude Code**

The listing for the iMessage plugin, which links Claude Code to iMessage on macOS, states that "Security is a core design principle." It names four measures and also describes a local architecture.

*Where access changes come from.* Changes to the plugin's access control can only happen through direct terminal invocation. An incoming message can never make them. According to the listing, this design prevents prompt-injection attacks, meaning attempts to steer an assistant with instructions placed in the text it receives.

*File sending.* When the plugin sends files, it blocks config directory paths.

*Pairing codes.* The plugin offers code-based pairing as one way of approving who can reach the assistant, and each pairing code expires after one hour.

*Static mode.* For unattended operation, a static mode locks down access at boot.

*Local architecture.* The plugin involves no external servers and no tokens. It gets messages by reading the Mac's local chat.db directly and delivers its answers through AppleScript, which the listing describes as fully local operation.